**Update a Memory: 200 response**

The Claude API's beta Update a Memory endpoint answers a successful request with a memory object (`BetaManagedAgentsMemory`) whose `type` is `"memory"`. The example below shows its fields with placeholder values. Under the endpoint's default `view=basic`, `content` is `null` instead of text.

```json
{
  "id": "id",
  "content_sha256": "content_sha256",
  "content_size_bytes": 0,
  "created_at": "2019-12-27T18:11:19.117Z",
  "memory_store_id": "memory_store_id",
  "memory_version_id": "memory_version_id",
  "path": "path",
  "type": "memory",
  "updated_at": "2019-12-27T18:11:19.117Z",
  "content": "content"
}
```